A digital agency builds Claude API apps for many clients from one account: a furniture retailer, a sports league, and now a cardiology practice. The technical director wants patient-data protections on for the cardiology project alone, then off when the contract ends.

HIPAA readiness, the arrangement for processing protected health information (PHI) under a Business Associate Agreement (BAA) with Anthropic, can't be scoped or reversed that way. It is enforced at the organization level, so it would apply to the retailer and league projects as well. It is also permanent once enabled, and an administrator can't disable it. In a HIPAA-enabled organization, requests that include ineligible features, such as code execution, can be refused with a `400` error.

The agency should use two organizations: a HIPAA-enabled one for the cardiology work and another for general-purpose API access.